`include_inherited` decides how much the Claude Rate Limits API reports about one workspace. The endpoint `/v1/organizations/workspaces/{workspace_id}/rate_limits` returns only overrides by default, meaning limit values stored on the workspace itself. With `include_inherited=true`, the response also carries the values that the workspace takes from its organization. The endpoint is part of the Admin API. In the Python SDK:

```python
import anthropic

client = anthropic.Anthropic()

rate_limits = client.organization.workspaces.rate_limits.list(
    "wrkspc_01JwQvzr7rXLA5AGx3HKfFUJ",
    include_inherited=True,
)
```